**Is RLHF the same thing as pretraining? I mix the two up when reading about Claude.**

They are separate stages. Pretraining is the initial training of a language model on a large unlabeled corpus of text. RLHF, which stands for reinforcement learning from human feedback, is applied to a model that has already been pretrained, with the aim of making its behavior consistent with human preferences. The mechanism works through comparison: people rank a set of two or more example texts, and the reinforcement learning process then encourages the model to prefer outputs similar to the ones ranked higher. Claude has been trained using RLHF to be a more helpful assistant.